`tool_choice`, image usage, the thinking configuration, and `output_config.effort` are four things to keep consistent between Claude API calls that rely on prompt caching, the feature that reuses stored prompt prefixes. A change to `tool_choice` invalidates the cache. So does a change in the presence or absence of images anywhere in the prompt. In both cases a new cache entry has to be created.